Claude Opus 4.6 (`claude-opus-4-6`) lost fast mode on June 29, 2026. Claude API requests that still carried `speed: "fast"` were not rejected. They ran at standard speed and were billed at standard rates instead of premium pricing. The `usage.speed` field in the response reported which speed had been used. Developers who wanted to keep fast mode had to migrate to Claude Opus 4.8.